An outside firm's bill for March looks high to Kofi, a legal billing analyst. He wants to see what each charge was for, and what rates and hours sit behind the people who billed, without opening screen after screen in Mitratech TeamConnect.

Mitratech Legal, a plugin in the Claude marketplace, addresses this kind of check. Its listing says that Claude can review TeamConnect invoices and their line items, and can look up timekeeper rates and hours. Kofi can ask Claude to review the March invoice line by line, then ask for the rates and hours of the timekeepers, the people whose time was billed. The plugin connects Claude to the Mitratech Legal Platform with ARIES™, and Kofi signs in with his own TeamConnect account, so his permissions decide which invoices Claude sees.